# Design note: team conventions for Claude in Amazon Bedrock

**Scope.** Our services call Claude through the Messages API on Amazon Bedrock's `bedrock-mantle` endpoint. They are written in several languages, and all of them authenticate with Bedrock bearer tokens.

**Client.** Because no service signs with SigV4 (AWS request signing), each can use the standard SDK client, which supports only bearer tokens on this endpoint. The base URL is `https://bedrock-mantle.{region}.api.aws/anthropic`, and the token goes in the API key option. The two option names vary:

- TypeScript spells them `baseURL` and `apiKey`, while PHP's `Anthropic\Client` uses `baseUrl` and `apiKey`.
- Python's `Anthropic` and Ruby's `Anthropic::Client` take `base_url` and `api_key`.
- C#'s `AnthropicClient` has `BaseUrl` and `ApiKey`.
- Go passes `option.WithBaseURL()` and `option.WithAPIKey()` to `anthropic.NewClient()`.
- Java calls `.baseUrl()` and `.apiKey()` on `AnthropicOkHttpClient.builder()`, and Rust calls `.base_url()` and `.api_key()` on `Client::builder()`.

**Default models.** New services start from the six models open to all Amazon Bedrock customers: `anthropic.claude-fable-5-1` (Claude Fable 5.1), `anthropic.claude-fable-5` (Claude Fable 5), `anthropic.claude-opus-4-8` (Claude Opus 4.8), `anthropic.claude-opus-4-7` (Claude Opus 4.7), `anthropic.claude-sonnet-5` (Claude Sonnet 5) and `anthropic.claude-haiku-4-5` (Claude Haiku 4.5). The AWS account still needs Amazon Bedrock model access enabled for whichever model a service uses.

**Tooling.** Anyone using Claude Code with Claude in Amazon Bedrock keeps it at the latest version by running `claude update`.

**Model upgrades.** Claude Code can move a project's code to a newer model. The owner of the service gives it a prompt such as `/claude-api migrate this project to the latest Claude Opus model`.